**Q: What's Sage Next?**

Sage Next is the name David-Alexandre Jost gave for the next iteration of Sage, the Epilepsy Foundation's Claude-powered epilepsy assistant. Jost, the Foundation's Chief Technology and Innovations Officer, told Anthropic that it adds authentication and long-term memory. With those, he said, it can carry something a person shared weeks ago into a later conversation, and even flag a medication risk they might have forgotten to raise with their neurologist. One finding was driving the new version: many power users treat Sage as a diary and want it to remember, which it couldn't do at the time of the interview since each session started fresh.